**Three system prompt fixes for Claude Opus 5.6's written output**

Readability, length and list formatting in Claude Opus 5.6 replies can all be adjusted through the system prompt, but the fixes differ in kind. One removes text, and two add it.

When prose is hard to follow, look for something to delete. Outdated style rules are the target, for example an instruction that tells the model to drop grammar to be brief. Anthropic found in testing that Claude Opus 5.6 wrote more naturally once such rules were gone, and the result was easier to read.

Length limits call for an addition, though only when the limit is strict. Claude Opus 5.6 can run slightly past a word or character maximum. Anthropic's sample text has the model target roughly 70% of the maximum, on the grounds that its replies turn out longer than it estimates. Two jobs are exceptions: editing the user's own text, and writing a piece for a form or application. There the model should land just below the limit. In testing, nearly all replies fit, and most came in about 20 percent short of the maximum.

The sample text also settles scope. A limit attached to a single request governs that one reply. A limit set for the whole conversation stays in force until the user asks for something longer. Safety information outranks the count, so a reply can still run over in order to include it.

Broken lists need a single sentence. Claude Opus 5.6 can leave a quote or code block at the end of a bullet unindented, which cuts the list in two. This system prompt line stopped the splitting in Anthropic's testing:

```text
When a quote or code block belongs to a bullet, indent it under that bullet so the list stays one list.
```